**Startup and resume speed in Claude Code 2.1.281**

Claude Code 2.1.281 improved interactive startup time by no longer running three things before the first frame: git reads, startup telemetry and the Bedrock/Vertex model-upgrade checks. It also shortened the time needed to resume very long sessions that have been compacted. That second gain is most noticeable through the Agent SDK and Claude Desktop.